**Which skill touched this row last?**

A process engineer opens a defect entry that looks different from yesterday. He needs to know whether the most recent write came from the write-up step or the investigation step, and at what time.

Two provenance fields answer him. In the claude-for-manufacturing plugin's quality register record, where each row tracks one NCR (nonconformance report), `last_written_by` is a string holding either `ncr-writeup` or `root-cause-capa`, the names of the two skills that write rows. `last_written_at` is a timestamp with zone. Both fields are required, and both skills write them.

The contract's sample row, shown after `ncr-writeup` ran and then `root-cause-capa`, reads:

```yaml
last_written_by: root-cause-capa
last_written_at: 2026-08-13T15:02:00-04:00
```

A row like this tells the engineer that the investigation skill made the latest write.